Anthropic maintains a Model deprecations page at platform.claude.com/docs/en/about-claude/model-deprecations. For each Claude model it gives the lifecycle status and the retirement commitment. A retirement commitment reads like the one for Claude Fable 5.2, which will be retired no sooner than November 9, 2027. A model marked retired may still be available on other cloud platforms.